**One cache write and two reads across three claims**

Three Claude API requests about different claims dropped from $0.2784 to $0.1273, a 54% reduction, when an unchanging manual was cached once and then read for the second and third claims. The earlier arrangement had led with a per-claim packet of about 1.1K tokens, which forced a cache write on all three requests. Moving that packet to the end, after a `cache_control` breakpoint on the manual, produced the saving. The Claude Cookbook's cost optimization guide (August 9, 2026) labeled this ordering "stable-first," and the figures reflected its single recorded run.